Financial statements, line items, segments, prices and capitalization each give their name to a tool in a Claude marketplace plugin for S&P Global data. Statements and line items have `get_financial_statement_from_identifiers` and `get_financial_line_item_from_identifiers`. Segments have `get_segments_from_identifiers`, while prices and capitalization have `get_prices_from_identifiers` and `get_capitalization_from_identifiers`. All five are listed under S&P - Deterministic Retrieval.